An IT lead at an import business wants most staff limited in where they can dial, with exceptions for one buyer and one warehouse phone, and wants control over the number that shows when staff call out. The company's divisions are Zoom sub accounts.

Zoom's classic OAuth scope `phone:master`, which views and manages all sub accounts' Zoom Phone information, includes outbound calling exception rule APIs at four levels: account, site, user and common area. The Zoom plugin in Anthropic's knowledge-work-plugins repository lists them in `classic-scopes.md`. Add user level outbound calling exception rule fits the buyer, and Add common area level outbound calling exception rule fits the warehouse phone. Destinations are handled by calls such as Get account level outbound calling countries and regions. For the displayed number, the scope includes Add customized outbound caller ID phone numbers and Remove customized outbound caller ID phone numbers.